**Worked example: grading 20,000 essays against one rubric**

A tutoring service must score 20,000 practice essays with Claude. Every request repeats the same long rubric, and nobody needs the results immediately.

**Choosing the endpoint.** Work that can wait suits the Message Batches API, which handles large batches of messages asynchronously. Its release notes set the price at 50 percent of the standard API cost. If the job would cost $400 at standard rates (an illustrative figure), that rate gives $200. The API entered beta on October 8, 2024, and dropped the beta header on December 17, 2024.

**Handling the repeated rubric.** The team places the rubric first and each essay after it, then sets a cache breakpoint, the marker that prompt caching uses. With the January 15, 2025, update, a breakpoint caused the API to read from the longest prefix already cached, automatically. Caching also works in batches, where support was optimized on January 10, 2025, to raise the cache hit rate.

**Estimating cache savings.** When prompt caching left beta on December 17, 2024, Anthropic described cost reductions of up to 90 percent and latency reductions of up to 80 percent. The team treats those as upper bounds and looks up the cache read price for its chosen model, since that price varies by model.

**Making feedback traceable.** Students want to know which rubric passage supports a comment. Citations, launched January 23, 2025, give source attribution, and the Messages API added plain text and custom content documents that day.

**Cleaning up.** The Message Batches API gained a delete endpoint on December 19, 2024, which the team adds to its end-of-job script.